**Briefing: what a user gets back after crm-autopilot logs a call**

**Subject.** The file log-call-happy-path.md is a worked example shipped with the crm-autopilot skill, part of the small-business plugin in Anthropic's repository anthropics/knowledge-work-plugins. Using invented people, an invented company and an invented deal, it demonstrates logging a completed calendar meeting to HubSpot when one person on the invite has no HubSpot contact record yet.

**Procedure.** A "Log this call" request passes through six steps:

1. Identify intent
2. Gather context
3. Resolve contact and deal
4. Execute
5. Approval gate
6. Report

**What lands in HubSpot.** The execute step writes a call activity, HubSpot's record of a call. It sets `hs_call_title` to the meeting's title and `hs_timestamp` to the meeting's time, and also fills `hs_call_body` and `hs_call_duration`. The activity is associated with the deal and with more than one contact, covering both the attendee already on file and the one just created.

**What the user reads.** The last step reports the deal, the call's title, duration and time, any new contact with its deal association, the placeholder status of the call body, and a HubSpot reference to the deal. The sample report reads:

> Logged call activity to Acme Q2 Expansion:
> *"Acme — technical deep dive" (30 min, 10:00am)*
> Created new contact: Ben Rivera (ben.rivera@acme.com) — associated to the deal.
> Call body is a placeholder — add your notes if you want them on the deal timeline.
> [HubSpot: Acme Q2 Expansion]